**Q: Claude Console org. What can I automate with the Admin API?**

Three kinds of objects: members, workspaces and Developer API keys. Members are the people in the Claude Console organization, each with one organization role such as admin or developer. Workspaces divide the organization, for example by team or environment; every organization has a default one, and each request to Claude runs in a single workspace. Developer API keys are the keys that call Claude in one workspace or several.

The Admin API needs an admin credential before anything else, such as a Console Admin API key, which manages the whole organization and which only admins create. Token usage and cost come from a separate API, the Usage and Cost Analytics API.